Before adding a new application design connector for her colleagues, an IT administrator wants to know exactly which actions it hands to Claude. For the Pega Blueprint connector in the Claude marketplace, the answer is short, because the listing names a single tool:

```
Create_Blueprint
```

Pega Blueprint is an AI-powered application design tool, and the connector makes its generation engine available to Claude via MCP. Generation happens through a single tool call: a user describes the application they want, and Claude calls the Blueprint tool to produce the full design in one step. When the administrator writes up the connector for her team, `Create_Blueprint` is the only tool name that she needs to record.